**Q: Before I tear apart our OAuth server: users add our connector in Claude and nothing offers them sign-up. Is our code the likely culprit?**

Hold off on the code. The **Continue with Claude** dialog box, a beta feature of signing in with Claude, stays off for a listing until Anthropic turns it on, so confirm that first. If Anthropic turned it on less than 2 hours ago, wait and retry.

Once that's ruled out, look in three places. One is the person's account, such as membership in a Claude Enterprise organization. Another is the connector itself, such as a form displayed in Claude before it connects. The third is where the person connects, such as Claude for iOS or Claude for Android.